Some observability platforms receive traces at an address that isn't their base OTLP URL followed by `/v1/traces`. For such a platform, a Claude API OpenTelemetry destination can be given a complete address. With an OTLP endpoint URL of `https://gateway.example.com/otlp`, you could enter `https://gateway.example.com/custom/traces`, since both share one host, as required. In the Claude Console, expand **Advanced** within the **Traces** section and put the address in the optional **Traces endpoint URL** field.